Wrong birthdays occasionally end up in what a gift-reminder assistant has saved. A support tool needs to find the bad entry, remove it, and blank out the earlier version, with no power to wipe a customer's entire collection.

The collection is a Claude Managed Agents memory store. On Claude Platform on AWS, two IAM actions cover the tool:

```text
GET    /v1/memory_stores/{id}/memories                      GetMemoryStore
GET    /v1/memory_stores/{id}/memory_versions               GetMemoryStore
DELETE /v1/memory_stores/{id}/memories/{id}                 UpdateMemoryStore
POST   /v1/memory_stores/{id}/memory_versions/{id}/redact   UpdateMemoryStore
```

Listing memories or memory versions takes `GetMemoryStore`; `ListMemoryStores` is the wrong action for those routes. `UpdateMemoryStore` handles the single deletion and the redaction, and it also permits creating and updating memories, which the team should bear in mind. `DeleteMemoryStore` authorizes only `DELETE /v1/memory_stores/{id}`, so the tool goes without it.